**Q: Where do retry settings go when constructing the PHP client for the Claude API? I can't find them among the constructor's arguments.**

They aren't there as arguments of their own. In the Claude API PHP SDK, the `Anthropic\Client` constructor accepts neither `maxRetries:` nor `timeout:`. Both are keys in an options array that you pass as `requestOptions:`. If you leave `maxRetries` out, it defaults to 2.

```php
use Anthropic\Client;

$client = new Client(requestOptions: [
    'maxRetries' => 4,
]);
```

Be careful with the other option. A `'timeout'` key belongs in the same array, but the SDK doesn't enforce it, so by itself it changes nothing. A timeout that works has to be configured on the HTTP client, for example a Guzzle client passed under the `'transporter'` key.